When a teacher wants an existing math lesson adapted into below-level, at-level and above-level versions, the agent skill doing the work needs pedagogy specific to math. Anthropic's k12-teacher-skills repository on GitHub, which holds the skills included with Claude for Teachers, keeps that guidance in its own file. The instruction there is that every one of eight differentiation rules applies to each differentiated lesson. That file is `references/math.md`, and the `k12-lesson-differentiation` skill loads it for math lessons.